Some commerce flows only work in sequence: seats must be held before they are confirmed, and identity verification precedes the eligibility check, which precedes submission. Claude Commerce Agents puts enforcement of that order in the backend, which tracks flow state per session and raises a custom exception class for any call that arrives too early. For the model to explain the required first step to the customer, the tool result should name that step instead of reading as a system failure. The anthropics/commerce-agents repository achieves this by mapping the class in an executor subclass through `domain_error`.